Approving your app doesn't guarantee that a customer's Claude organization can be charged. The organization might have no billing set up, for example, and then a Claude API request that you bill to its user profile through Linked billing (Claude Platform OAuth, beta) is refused. An organization that can't be billed is one possible meaning of the refusal code `user_profile_not_billable`.